A developer building a lab notebook assistant wants Claude to run Python simulations. She inspects the responses for a dedicated Python action and finds only file edits and shell commands, so she wonders whether a setup step is missing.

Nothing is missing. The Claude API's code execution tool runs in a sandboxed container that has Python pre-installed. Running a program takes two moves: Claude writes the Python with the file operations sub-tool, which creates, views, and edits files, and then launches it with a Bash command.

A request needs only the tool entry, such as `{"type": "code_execution_20250825", "name": "code_execution"}`, in its `tools` array. To show the simulation's steps in the notebook, she can read the response's `server_tool_use` blocks, which record what Claude ran. Available libraries are limited to the pre-installed ones, because the container has no internet access.